The operator of a warehouse label-printing agent fixed a ping leak by hand, rebooted a node, and found sandboxes answering each other's pings again.

When a Kubernetes network plugin lets pings past network policies, sandboxes of self-hosted Claude Managed Agents need echo requests dropped on every sandbox node, and the node must run both commands at each boot:

```bash
iptables -w -t mangle -I PREROUTING 1 -i veth+ -p icmp --icmp-type echo-request -j DROP
ip6tables -w -t mangle -I PREROUTING 1 -i veth+ -p ipv6-icmp --icmpv6-type echo-request -j DROP
```

Adjust the interface name first. `ip link` shows the pods' interfaces; put their prefix where `veth` appears. If they have a `master`, for example `cni0` on k3s, that name replaces `veth+` entirely. Then ping one sandbox pod from another again, and treat the fix as done only when the result is `100% packet loss`.